How far does encryption reach when Claude calls a private Model Context Protocol (MCP) server from claude.ai? Every request is protected by TLS between Anthropic and the proxy in your network. Beyond that point, a route can target an internal HTTP or HTTPS URL, and one that begins with `http://` carries the request to the server without encryption. This describes a Claude Enterprise MCP tunnel, which also serves no organization other than its creator.